**Decision guide: choosing a credential for the Claude Admin API**

The Admin API, which manages an organization's members, workspaces, invites, and API keys, accepts three kinds of credential. The endpoints that you plan to call narrow the choice first.

**Will you call the service-account, federation-issuer, or federation-rule endpoints?** Use an access token with the `org:admin` scope, because those endpoints accept nothing else. In a Claude Console organization, sensitive actions such as inviting a member also require this token by default. Send it in the `authorization: Bearer` header. A user must hold the admin role to obtain one.

**Does that token have to work in CI or another non-interactive workload?** Mint it with Workload Identity Federation (WIF). The interactive `ant auth login` sign-in of the `ant` CLI isn't the route for such jobs.

**Is your work outside the token-only endpoints and actions?** Two types of key are then open to you as well:

| Credential | Headers | Condition |
| --- | --- | --- |
| Console Admin API key (begins `sk-ant-admin...`) | `x-api-key` or `authorization: Bearer` | Only organization members with the admin role can provision one |
| Personal key or service account key | `x-api-key` or `authorization: Bearer` | Must be scoped to the organization; has the permissions of its linked account |

As an example, an onboarding job that invites new colleagues to a Claude Console organization performs a sensitive action. Under the default behavior it needs an `org:admin` token, and if the job runs unattended in CI, WIF is the way to mint that token. A Console Admin API key wouldn't be accepted for the invite by default, even though an admin provisioned it.